`/privacy-legal:reg-gap-analysis` is the regulation-to-policy gap analysis command in the privacy-legal plugin of Anthropic's claude-for-legal repository. It diffs a new regulation against the team's policy. Its output has two parts: a list of the gaps it found, and a remediation plan that assigns owners and deadlines. As with every output of the plugin, the result is a draft for attorney review.

```
/privacy-legal:reg-gap-analysis
```